The severity counts on a `Claude Code Review` check run, posted by Claude's managed Code Review service for GitHub, cover more than the latest review. They also include findings from earlier reviews of the same pull request whose threads remain open. The exception is a check run that kept an earlier result instead of starting a new review after a push. With the title `Code review skipped — no new changes`, still-open nits and pre-existing findings from earlier reviews are left out of the counts, and no Important finding from the earlier review is still open.